**`GOOGLE_APPLICATION_CREDENTIALS` with a service account key file**

`GOOGLE_APPLICATION_CREDENTIALS` tells Claude Code which credentials file to use. To authenticate to Claude Models on Google Cloud (Anthropic managed) with a service account, set the variable to the path of the service account key file. Set it in the shell or the CI job where Claude Code runs. The service account needs the `roles/claude.user` IAM role on the Google Cloud project, and this method does not require the gcloud CLI.